**Token expiry and dynamic headers for MCP servers in Claude Code**

OAuth tokens expire, and starting with version 1.0.110 on September 10, 2025, Claude Code refreshed the tokens used for MCP (Model Context Protocol) proactively, ahead of expiration. A separate need is sending an MCP server headers that are dynamic instead of fixed. Support for that came on September 19, 2025, in version 1.0.119, by way of a configuration named `headersHelper`.